# Questions about Claude Opus 5.6, retention and EFS

**What retention does Claude Opus 5.6 require?**
It requires 30-day data retention, unless your organization qualifies to use the model with Zero Data Retention (ZDR).

**How does Enterprise Frontier Safeguards help?**
Enterprise Frontier Safeguards (EFS) is ZDR for eligible organizations that use Claude's most capable models, such as Claude Fable 5.2. It is a beta, offered under your agreement with Anthropic. Your prompts and responses aren't retained by Anthropic. Sealed Safety Data, meaning encrypted prompts, responses and model reasoning, goes to storage you own. If you're eligible for EFS, you can use it for Claude Opus 5.6.

**We already have Legacy ZDR. Do we need EFS for this model?**
Possibly not, so check whether you can use Claude Opus 5.6 under Legacy ZDR. The arrangements do differ. Legacy ZDR limits model and capability access, runs no automated safety monitoring and retains no Sealed Safety Data. EFS opens Claude's most capable models, includes monitoring and stores the data in your bucket.

**Does Amazon Bedrock work the same way?**
No. On Bedrock, EFS might not write Claude Opus 5.6 data to your bucket, and eligible customers can qualify for ZDR on the model without one. You get EFS access on Bedrock through AWS.

**What about Claude Models on Google Cloud (Google managed)?**
The same two points apply: this model's data might not reach your bucket, and eligible customers can qualify for ZDR without a bucket. Even if you have one, get your Anthropic account team to confirm ZDR for Claude Opus 5.6 before depending on it. That team is also your route to EFS access on this platform.